**About five business days between approval and access**

Roughly five business days separate approval from model access when an organization uses the program's restricted Claude model through a cloud provider. Approval on its own doesn't mean users can start that day. Organizations on a committed contract have extra work as well, since they also go through a private offer in the cloud marketplace and fill in a form. These timing points apply to the Cyber Verification Program (CVP).